Maintenance manuals for industrial bakery ovens run long, and one manufacturer's generator, built on `claude-sonnet-5-6`, keeps cutting off mid-chapter. The developer's workaround is a follow-up message saying "keep going", with the halves glued together by hand.

Resumable Messages, a Claude API beta (header `resumption-2026-10-08`), lets a single turn span several requests. When a request that enables it stops at `max_tokens` or the server timeout and can be resumed, the paused response carries a resumption token in `stop_details.resumption`:

```json
{"type": "available", "token": "..."}
```

A later request resumes the turn with that token. The paused response's `content` holds the complete blocks, while `incomplete_content` shows the unfinished block for information only and must not be sent back in `messages`. With streaming, the token arrives in the `message_delta` event. New resumption types can be added, so the generator should test for `available` specifically.